Some questions about MCP Apps, the interactive UI extension of the Model Context Protocol (MCP), reach beyond one group. How apps are discovered, distributed, and described with metadata involves the Registry WG. Interactive UI inside agentic flows and task lifecycles involves the Agents IG. Support in SDK languages other than the TypeScript reference implementation involves the SDK WG. In each case, the group coordinating from the extension's side is the MCP Apps Working Group.